A surgeon with an idea for a new implant gives short answers during protocol setup and leaves the patient group blank. She wonders whether the gap will be noticed.

The clinical-trial-protocol skill in Anthropic's anthropics/healthcare GitHub repository addresses this in the notes for Claude that close its initialization step. Claude is told to ask clarifying questions when information is incomplete and to validate that required fields are not empty, which covers her missing answer. It is also told to be friendly and conversational while collecting information.

Further instructions concern the output. The `intervention_id`, the identifier generated from the intervention name, must be filesystem-safe, with no spaces or special characters. The metadata file, `waypoints/intervention_metadata.json`, is to be clean, formatted JSON with proper indentation. Finally, Claude is to use the right terminology for device versus drug interventions; for her implant, the setup asks about "Intended Use", where a drug project asks about "Indication".